**Same fingerprint before and after setup. Should I just run the tool-call test and see?**

Not yet. When you replace a setup-created CA on a Claude Enterprise MCP tunnel, an unchanged fingerprint means you revoke nothing and recheck the procedure's conditions. On Helm, `tunnel.domain` must be set, `certificates` must have only `setupTokenSecret` naming `tunnel-setup`, and `setup.skip` can't be `true`. On Docker Compose, compare the `setup` service and `.env` with the reference deployment. Then start again at deleting the stored CA, which can't be undone, and run setup immediately. The tool-call test belongs after the fingerprint changes, once no old pod remains (Helm) and every added host has the new server certificate (Docker Compose).